**`rm -rf` in `sh -c` scripts and on positional parameters**

An `rm -rf` can be tucked inside a double-quoted `sh -c` script, or aimed at positional parameters. Claude Code has caught both patterns since September 4, 2026, when version 2.1.261 widened its coverage to include them. The check that raises a prompt for these commands is the dangerous-`rm` safety prompt.